Three mistakes can leave an MCP App's embedded website without an allowed origin in Claude. The connector may be of a kind for which Claude doesn't allow the origin, such as a directory connector with a Community listing or a local server. The `_meta` object may sit somewhere other than the content item. The declared origin may be written in a form that Claude doesn't accept. A developer checks each of the three when the developer console on the Claude page shows a Content Security Policy error that names `frame-src`.